**I have a few unrelated chores for Claude Code. I'd like to kick them all off and ignore them unless one gets stuck. What do I use?**

Open agent view:

```bash
claude agents
```

Agent view, currently a research preview in Claude Code, is a single screen from which you dispatch sessions that run in the background and monitor them. It suits your case of several independent tasks: you hand each one off, see its status at a glance, and step in only when a session needs your attention. You are the coordinator in this approach. Sessions dispatched from agent view report their results to you alone, so no lead agent collects them on your behalf.